Before launching a podcast research agent that searches archives and fetches transcripts, its developer writes a review checklist. It has a single line: return Claude's reasoning intact after every lookup.

The line is correct but incomplete. On Claude Platform, using thinking (Claude's reasoning before it answers) in a tool loop involves three more topics besides the blocks to send back: changes made during a turn, tool choice, and where in the loop thinking appears. Anthropic's reference on thinking with tool use covers all four, so each gets a checklist entry.

Placement already affects parsing. The agent should pick blocks by `type` and read answers from `text` blocks, because a response that includes thinking starts with a `thinking` block and `content[0]` has no `text` field. It also can't count on seeing one: with adaptive thinking, Claude skips thinking on requests it can answer directly, and no effort level guarantees a block.